Anthropic's CLI, `ant`, gives every Claude API resource its own shell subcommand. Request bodies are assembled from typed flags or from YAML supplied on stdin, so the JSON that `curl` would need never has to be written by hand. Beta features get similar help: a command that carries the `beta:` prefix has the right `anthropic-beta` header set for it automatically.